An unlink is not a ban in the Sign in with Claude beta. It ends the sign-in connection, the lasting link between an OAuth app and a user's Claude account, but it leaves the user unblocked, and the `sub` claim in the user's ID token stays the same. A developer who wants to stop that person from signing in again has to block that `sub` inside the app.